**I do a lot of notebook work in VS Code. I think the Claude Code extension can attach a cell along with its error output now. Is that so?**

It can. In Claude Code 2.1.331 the VS Code extension added "Add Cell to Chat" to the notebook cell menu, and it attaches the cell together with its outputs or error.

Two other changes in that release help with adding context. Changed files in the Source Control view gained "Add to Chat" in their right-click menu. The @ file menu was also reordered: files from your open editor tabs come first, with the most recently used one on top.